**I blocked a label and nothing changed in the Claude pane**

*Just updated our blocked sensitivity labels, yet Claude for Excel still reads the workbook. Shouldn't it apply instantly?*

Changes to the list of blocked Microsoft Purview sensitivity labels, an Enterprise plan setting, don't reach an open add-in right away. Two situations differ. If this is the first label your organization has blocked, a Claude add-in for Excel, PowerPoint, Word, or Outlook that was already open does not check labels at all until you reopen it. If the list already had labels and you changed it, wait 15 minutes, then reload the add-in, and reopen the document as well if you have it open.